**Getting the inference credential from an executable in Claude Desktop on 3P**

Claude Desktop on 3P (third-party mode) can obtain its inference credential by running an executable that prints it, optionally together with headers to attach to each model request. The administrator gives the executable's location as an absolute path. A path set in an MDM profile, the local configuration file or the Enterprise Admin Console needs no user approval, while one from a bootstrap server may need it. Supported from version 1.2581.0, the setting is labeled "Helper script", and its key is `inferenceCredentialHelper`.